**Re-exported my token and the Claude Admin API still returns 401. Now what?**

Sign in again, then export once more. The `org:admin` token held in `ANTHROPIC_AUTH_TOKEN` is short-lived, and nothing renews it in that variable, so recovery after an interactive `ant` CLI sign-in has two stages.

Stage one is the re-export you already tried, which gets a new token if the old one has expired. Stage two applies when 401s continue:

```bash
ant auth login --profile admin --admin
export ANTHROPIC_AUTH_TOKEN=$(ant auth print-credentials \
  --profile admin --access-token)
```

Repeat the exact `ant auth login` command you used originally. If you signed in with `--scope "org:admin"` in place of `--admin`, use that flag again here.